The migration to API version `2026-10-21` for a C# project using the Claude API includes upgrading the Anthropic C# SDK to 13.0.0. That release of the `Anthropic` NuGet package is the first to use `2026-10-21`. For a project on an earlier major version, the upgrade is a major-version change, because the SDK's requests use the API version that was current when its major version was released. Anthropic's guide "Migrating to API version 2026-10-21" explains how to upgrade.